**A customer sends "any update?" while an MCP connector call is still pending. Forward it to Claude right away? We use async tools on the Claude Messages API.**

Queue it on your side for now. As long as a server tool call, an MCP connector call, or a run of Claude's code (programmatic tool calling) is unfinished, the `user` message can contain `tool_result` blocks and nothing else. A text block with the customer's question doesn't belong there, even beside valid results.

Check each new response for those three kinds of unfinished work. Once a response leaves none of them open, release the queued text and send it to Claude.